Relative-path plugin sources don't work in a Claude Code plugin marketplace that is added as a direct link to a hosted `marketplace.json`. The reason is that Claude Code fetches only that one file from the link. A direct link of this kind is the marketplace source type named `url`, and the link goes in its `url` field. The same type name means something else as a plugin source, where `url` is a git repository to clone.